"EcoFlow Pro" is a product name that a worker LLM made up during the sample run of the Claude Cookbook orchestrator-workers tutorial (Python, December 19, 2024), where an orchestrator LLM assigns subtasks to workers. The task was only "Write a product description for a new eco-friendly water bottle". The workers added specifics that nobody had provided, including the model number EF-750-INS, certifications such as ISO 14001 and a figure of 2.8 kg CO₂e per unit. All of it is generated example copy rather than supplied product data.